`enabled` and `disabled` are the two optional nested attributes of `state`, the argument that turns the Compliance API on or off in the Anthropic Terraform provider's `anthropic_compliance_settings` resource. Neither attribute has any fields of its own, so each is written as an empty object. The argument therefore looks like this:

```terraform
state = { enabled = {} }
```

or like this:

```terraform
state = { disabled = {} }
```